**Q: What does Claude Desktop on 3P do when the credential expires halfway through a session? Our helper always needs user input.**

By default, it runs the credential helper script (the executable in `inferenceCredentialHelper`) again to recover silently. That behavior is controlled by `inferenceCredentialHelperSilentRefreshEnabled`, a boolean labeled "Re-run helper for silent refresh", available since version 1.10628.0 and defaulting to true. Since your script can't run without user input, set it to false. In Claude Desktop on 3P (third-party mode), a value from a bootstrap server takes effect only once the user approves it, unless machine-scoped device management set that server's address; `trustBootstrapDelivery` overrides that default. No approval is needed for an MDM profile, the local configuration file or the Enterprise Admin Console.